**Same promote request, different status code the second time**

*Odd one. With scanning on in Claude Enterprise, I tried to serve a plugin version showing `errored` / `scan_unavailable`. I got `503`, tried later, and got `400 scan_failed`. Is the API flaky?*

Both answers are defined for that state. When a version's `content_scan` has `status` `errored` and `reason` `scan_unavailable`, the Plugins API checks the scan again as part of your `POST /v1/organizations/plugins/{plugin_id}` request, and the fresh result determines the response. The `503` told you the result was still unavailable. The `400 scan_failed` told you the scan could not run.

Don't infer member access from this state either: for `scan_unavailable`, the response does not show whether the plugin is being withheld from members.